A developer changes effort on a Claude API request with thinking type `"enabled"` and sees the same thinking as before. The explanation is that extended thinking takes its depth from the thinking budget, so the parameter to adjust is `budget_tokens`. On Claude Opus 4.5, effort still has a role: it operates alongside the budget and shapes the response as a whole.